Last year a ceramicist who also designs her own packaging wrote down when she would and would not use AI. She came across the note recently and found that it described work she no longer does. Nothing had told her it was out of date.

Claude Academy's AI Fluency for Creative Work course warns about this failure: a personal AI use policy without revision triggers goes stale silently. A revision trigger is something named in the policy that will make its author revisit it. "When you will revisit" is one of the three questions that anchor the policy, alongside where AI fits and what is disclosed to whom. In the exercise "Your Personal AI Use Policy," part of the "Putting It All Together" lesson, she writes those triggers into the document itself so that it remains a living policy.